A locked macOS keychain could hold back Claude Desktop's update restart for as long as 72 hours, beginning with v5.11492.0 on 2026-11-12. The wait applied only where the administrator had left the enforcement hours without a number; once a number was configured, the lock on the keychain caused no delay. The two keys involved were `autoUpdaterEnforcementHours` and `installedUpdateEnforcementHours`.